`recording:master` is the Zoom classic OAuth scope for viewing and managing sub accounts' user recordings. The `classic-scopes.md` file in the Zoom plugin of Anthropic's knowledge-work-plugins repository associates it with List all recordings, List an account's recordings, List archived files and Get meeting recordings. It also lists APIs for deleting and recovering recordings, getting and updating meeting recording settings, and managing recording registrants and registration questions. Get a meeting transcript is not among them.